**A greeting that announces its plugin origin in the Claude Agent SDK for Python**

Telling the user that a message came from a custom plugin loaded via the Python SDK is one of the jobs of an example command in the `anthropics/claude-agent-sdk-python` repository. Once a user runs it, the command's text directs Claude to offer a warm greeting, state that plugin origin, and go on to say what plugins are for, namely extending Claude Code with custom commands, agents, skills, and hooks. These directions make up the Greet Command of the repository's demo plugin, written in the Markdown file `greet.md`.